# How Claude Code resolves duplicate MCP server definitions

Claude Code can learn about an MCP (Model Context Protocol) server, a connection to an external tool or data source, from several places. You can configure it at local scope (private, one project), project scope (shared through `.mcp.json`) or user scope (private, all your projects). A plugin can bundle it, or it can arrive as a claude.ai connector. When the same server shows up in more than one place, Claude Code makes a single connection.

The winning definition comes from the place with the highest precedence:

1. Local scope
2. Project scope
3. User scope
4. Plugin-provided servers
5. claude.ai connectors

The last two positions swap in `claude -p`, Agent SDK and VS Code sessions, where connectors outrank plugin-provided servers.

An organization can sit above the whole list. A server provided through the `managedMcpServers` managed setting ranks higher than all five, so when any of them duplicates it, Claude Code connects the organization's definition. This requires Claude Code v2.1.259 or later.

Selection is all or nothing. Claude Code takes the entire server entry from the winner and does not merge fields across scopes, so a field that exists only in a lower-ranked entry has no effect.

What counts as a duplicate depends on the kind of definition. Among local, project and user scope, the test is the server's name. For plugin-provided servers and claude.ai connectors, the test is the endpoint: one that points at the same URL or command as an enabled server ranked above it is treated as a duplicate.